Voice and tone matching is one of the Claude-powered components of Apollo's sales engagement platform. Anthropic's customer story explains that Claude analyzes samples of a user's past successful emails to learn that salesperson's writing style, then adapts all generated content to match the person's voice and preferred tone. The model that the story names for generating Apollo's AI-driven outbound messages is Claude 3.5 Haiku.